A managing editor at a software company oversees articles meant to improve how the product shows up in AI answers. One outline is waiting for her sign-off, one draft needs another pass, a finished piece is ready to go out, and an item that was removed last week has to come back. She wonders how much of this she can do from Claude.

All four jobs fall within the content workflows of the AthenaHQ plugin for Claude. AthenaHQ is a platform for measuring and improving how brands appear across AI answer engines, and the plugin's workflows let users create, revise, approve, publish, move, restore and delete briefs, drafts and content. She can approve the brief, revise the draft, publish the finished piece and restore the removed item. The plugin's listed tools include `approve_brief`, `create_content`, `edit_content` and `delete_content`.